Pairing in Claude Tag setup (Team and Enterprise plans) connects the whole Slack workspace to a Claude organization, but it doesn't make Claude respond yet. Claude answers mentions only after the Launch Claude Tag step is finished, and an earlier mention gets a notice that starts "Claude isn't on in this channel yet." After launch, people can tag Claude in any channel it has joined, unless the organization limits Claude Tag to specific channels.